# Briefing: token spend in the single-agent-loop-kit support-desk runbook

**Subject.** The support-desk runbook in anthropics/single-agent-loop-kit has Claude Code audit an example support agent and measure it with an eval of nineteen tasks. This briefing covers where the tokens go and how they are forecast.

**Size of a run.** Each live pass through the nineteen tasks makes around a hundred model calls, and those calls spend real tokens. The expensive tasks are the three diagnostics tasks that read the 900-line device log.

**First forecast.** After two paid probe calls on tasks `t08` and `t09`, recorded as variant `probe`, this command prints a token range for the baseline, meaning the full run of the unchanged system:

```bash
python3 ../../skill/scripts/estimate.py .claude/hillclimb/support-desk probe --tasks 19 --reps 2 --heavy 3
```

It also prints a likely figure, which assumes that three of the nineteen tasks are as heavy as `t09`. The runbook calls this estimate rough on purpose. Once a baseline exists, later estimates are drawn from it and come much closer.

**What the figures omit.** Only the eval runs are counted. The tokens that Claude Code uses while reading and editing are left out, and nothing is converted to money, since prices differ by model.

**Where the user decides.** The runbook says Claude Code stops four times: after the audit, before the paid run, after the baseline and after the fold of a subagent. Every check-in gives what it found, what it recommends and why, and one question. Two of them concern spend directly. The stop before the paid run presents the eval, the number of conversations and the token estimate. The stop after the baseline sets the tokens used against that estimate, alongside the score, the reasons for failing tasks and any subagent chain that has no eval task.